# Comparing the five example philosophies in canvas-design

Anthropic's canvas-design skill, in the anthropics/skills repository on GitHub, instructs Claude to write a design philosophy (an aesthetic movement put into words) and then to express it as visual art. Five examples illustrate what such a movement can be. The skill warns that they are condensed and that an actual design philosophy should run to 4-6 substantial paragraphs.

| Example | Core idea | Visual means | Named influences |
|---|---|---|---|
| "Concrete Poetry" | Communication through monumental form and bold geometry | Massive color blocks, sculptural typography, Brutalist spatial divisions | Polish poster energy meets Le Corbusier |
| "Chromatic Language" | Color as the primary information system | Color zones that create meaning, small sans-serif labels | Josef Albers' interaction meets data visualization |
| "Analog Meditation" | Quiet visual contemplation through texture and breathing room | Paper grain, ink bleeds, vast negative space | Japanese photobook aesthetic |
| "Organic Systems" | Natural clustering and modular growth patterns | Rounded forms, organic arrangements, diagrams and iconography | None named |
| "Geometric Silence" | Pure order and restraint | Grid-based precision, dramatic negative space | Swiss formalism meets Brutalist material honesty |

The examples differ in what carries the meaning. "Concrete Poetry" relies on visual weight and spatial tension, and its typography consists of huge single words and tiny labels. "Chromatic Language" encodes information spatially and chromatically, using words only to anchor what color already shows. In "Analog Meditation", photography and illustration dominate while the typography is "whispered". "Organic Systems" keeps text to key labels floating in space, and "Geometric Silence" lets structure communicate through small essential text and large quiet zones.

Two of the five draw on Brutalism: "Concrete Poetry" takes its spatial divisions, and "Geometric Silence" takes its material honesty.